**`command_source` on Claude Code's user prompt event**

`command_source` is an attribute of the `claude_code.user_prompt` OpenTelemetry event that Claude Code logs when a prompt is submitted. When the prompt involves a command, the attribute gives that command's origin as one of three values: `builtin`, `custom`, or `mcp`. Plugins have no value of their own, and a command provided by a plugin reports as `custom`.